**Keeping the judge's reasons next to the score**

A quality score of 7.2 says little without the judge's reasoning behind it. In the per-case `results.jsonl` rows of a `/claude-api hillclimb` eval loop for a Claude-powered app, that reasoning can be saved as `{metric_id: "judge reasoning"}`, for instance `{"quality": "Cites two sources; balanced."}`. The key is `explanation`; it is optional and intended for judge-kind metrics. It sits beside `grade`, which holds the score as a bool, a single number or a dict from metric id to number.